"Practical Debug Steps" is the four-step list in the Zoom plugin for Claude's reference "Web: Joining Meeting Timeout / Browser Restriction", which covers the Zoom Meeting SDK for web. Step one is to try from a different network, such as a hotspot, in order to isolate policy blocks quickly. Step two is to disable ad blockers and privacy extensions for the site. The remaining two steps cover a DevTools check and an enterprise allowlist question.